**Can someone show a full tool schema next to its function?**

I learn best from complete examples. What does a Claude API tool schema look like for a small Python function that returns the current time?

**Answer:** Here is a `get_current_datetime` function, followed by the schema that describes it to Claude:

```python
def get_current_datetime(date_format="%Y-%m-%d %H:%M:%S"):
    if not date_format:
        raise ValueError("date_format cannot be empty")
    return datetime.now().strftime(date_format)

get_current_datetime_schema = {
    "name": "get_current_datetime",
    "description": "Returns the current date and time formatted according to the specified format",
    "input_schema": {
        "type": "object",
        "properties": {
            "date_format": {
                "type": "string",
                "description": "A string specifying the format of the returned datetime. Uses Python's strftime format codes.",
                "default": "%Y-%m-%d %H:%M:%S"
            }
        },
        "required": []
    }
}
```

The schema has the three main parts of a tool specification: `name`, `description` and `input_schema`. Its one property, `date_format`, mirrors the function's single argument, including the default value, and the `required` list is empty.